A developer at a travel company runs an internal itinerary-checking tool on Claude Platform on AWS, in an organization with access to the Enterprise Frontier Safeguards (EFS) beta. He wants to read past prompts and answers, and assumes that changing a setting later will wipe whatever was saved.

Once an organization has EFS access, workspaces configured to retain data may keep copies of API requests and responses. This holds whether they retain data in Anthropic-managed storage or in the company's own bucket.

His team can read a copy in only two cases: it connects **Safety Case and Transcript storage**, or Anthropic flags the copy for the team's review. Connecting that storage is the step within his team's control. His cleanup assumption fails, because reconfiguring workspace or organization settings later doesn't remove copies already kept.